Some answers in the tests for a board-game rules helper feel debatable to its solo developer, who builds on the Claude API and has no colleague to ask. She wants a second opinion on the labels now and then, without running a large review each time.

The practice that fits is a periodic check by a strong model. She gives it three things to read: the eval's cases, the rubric used for scoring, and a few graded transcripts. Then she asks where a reasonable person would disagree with the label. Anthropic's eval health checklist audits large case sets in three tiers, starting with programmatic checks over the full set and a close read of twenty to fifty sampled cases. Its tier-3 auditor is the scaled-up version of her check, which is worth running whether or not an audit found problems.